**Decision guide: where to look when an AI extraction underperforms, based on Carta Healthcare's experience**

This guide draws on "How Carta Healthcare gets AI to reason like a clinical abstractor," which Anthropic published on April 8, 2026 in its then-new series "How startups build with Claude." The series covers how hypergrowth organizations are transforming their industries with AI. This installment shares engineering lessons from Lighthouse, Carta Healthcare's platform for turning patient records into clinical registry data with Claude, and holds that context engineering is as important as model capability at scale.

**If the model is left to work from whatever is available,** begin with the inputs. Hannah Glaser of Carta Healthcare recommends first asking whether the model is being given what it needs to reason.

**If the prompt looks strong but answers are poor,** examine the context. The article defines context engineering as choosing what to include, what to exclude and in what sequence, and says an AI agent's performance depends on what the model is given as well as on the model itself. Information that is incomplete, unordered or poorly scoped makes even the best prompt underperform.

**If some fields work and others do not,** consider each field separately. In Lighthouse, every extracted data point needs different documents, a different time window and a different amount of context.

**If an aggregate score is the only signal,** improve the evaluation. Matthew Mazzanti of Carta Healthcare advises a framework that is built early, granular and designed to isolate variables, so that a problem can be traced to a specific prompt, a context issue or a retrieval gap. He warns that teams who skip it spend more time debugging than building.